**Design note: a timeline view built on Compliance API remote session messages**

The view displays the entries returned by the Compliance API's Retrieve remote session messages endpoint. Each row shows a lane, a time and an attribution.

**Lanes.** The entry's `role` selects one of three lanes: `user`, `assistant` or `control`. The `control` lane holds permission requests, their answers, and requests about a tool call on the user's own computer. Because a `control` entry can hold other blocks too, the lane renders every block in the entry.

**Times.** Each entry has `created_at`, the time it was recorded. A message received outside the session's own turns can have a second time in its `delivery` object. For type `poll_event`, `sent_at` is when the Slack message was posted or when an event from a subscribed source was delivered. For type `queued_notification`, `queued_at` is when the notification entered the session's queue. Both are RFC 3339 times as the server recorded them, and both are null when it recorded none, so the second time is optional in the layout.

**Wording for notifications.** A `queued_notification`, such as a pull-request comment, appears whether or not the session has read it. The row says "queued" and never "read", and it shows `origin`, for example `github_webhook`.

**Wording for Slack senders.** A `slack_user` sender is labeled "Slack account" with its `user_id`, because an app's bot user also has such an account. On an edit or deletion, the label is "author", since that is who the sender identifies.

**Attribution.** On an agent-owned session, several people may take part, and `sent_by_user_id` can be null when no one human account can be credited with the turn. The row then shows "unattributed". Permission requests and answers show an account only where `decided_by` is `user`, the one case in which the field is set on them.